`/v1/organizations/usage_report/claude_code` is the endpoint of the Claude Code Analytics API, which returns daily Claude Code productivity metrics for organizations on the Claude Platform. A request passes a Console Admin API key in the `x-api-key` header. This cURL example reads the key from `$ANTHROPIC_ADMIN_KEY`:

```bash
curl "https://api.anthropic.com/v1/organizations/usage_report/claude_code?starting_at=2025-09-08" \
  -H "anthropic-version: 2026-10-21" \
  -H "x-api-key: $ANTHROPIC_ADMIN_KEY"
```